**I'm starting a fresh integration that manages MCP tunnels. A teammate pointed me at `GET /v1/organizations/tunnels` on the Admin API. Is that still the right place to begin?**

No, that advice is out of date. `GET /v1/organizations/tunnels` is deprecated and will be removed after a migration window. A new integration should use `/v1/tunnels` on the Claude API. Two things differ from the older setup. The beta header to send is:

```
anthropic-beta: mcp-tunnels-2026-06-22
```

The credential is a WIF token carrying the `workspace:manage_tunnels` scope. Your teammate may also hand you the `mcp-tunnels-2026-05-19` header value and the `org:manage_tunnels` scope. Those belong to existing integrations on the deprecated Admin API endpoint, which continue to work during the migration window.